**TypeScript: `TypeError` from `new Anthropic({ apiKey, credentials })`**

*Worked in v0 of `@anthropic-ai/sdk`. Throws in v1. What changed?*

In TypeScript SDK v1, the release for Claude API version `2026-10-21`, a client takes at most one of `apiKey`, `authToken`, `credentials`, `config` or `profile`. Combining two or more in `new Anthropic()` throws a `TypeError`, and so does combining them in one `withOptions()` call. Values of `null` and `undefined` aren't counted.

Your v0 code ran because the SDK sent the API key and disregarded `credentials`. Now you choose:

```typescript
// v0: sent the key, ignored `credentials`. v1: TypeError
const client = new Anthropic({ apiKey, credentials });
```

```typescript
// v1
const client = new Anthropic({ credentials });
```

To keep authenticating with the key as v0 did, pass `apiKey` alone.